Sharing a chat, or unsharing it, has two entry points in Claude's new look: the "···" beside the chat's title and Share in the upper right corner. To review what you have shared, open Library, choose Anyone, then Shared by you. Anyone with archived chats reaches them by clicking Library's filter icon, then Status, then Archived. These paths apply to the beta layout that Free, Pro, Max and Ultra plans are gradually receiving on the web and in Claude Desktop.